A game studio plans to generate quest dialogue with Claude Fable 5.2 and needs to know how much traffic its Claude API usage tier allows. The standard limits cover requests (RPM), input tokens (ITPM), and output tokens (OTPM) per minute:

| Tier | RPM | ITPM | OTPM |
| --- | --- | --- | --- |
| Start | 4,000 | 500,000 | 100,000 |
| Build | 10,000 | 1,500,000 | 300,000 |
| Scale | 13,000 | 4,000,000 | 800,000 |

Claude Fable 5.2 has these limits to itself. Claude Fable 5.1 and Claude Fable 5 get the same numbers in a second row that they share between them. Writers needing 250,000 generated tokens a minute would exceed Start and fit within Build.

The studio should not apply the table to Claude Mythos 5.2, Claude Mythos 5.1, or Claude Mythos 5, since those three share their own set of limits.